**The right ID, the wrong session**

Mei, a research software engineer at a university lab, saved the ID of a helper agent that analyzed her simulation code. Her second Claude Agent SDK call mentions that ID in the prompt, yet the helper's earlier work is out of reach.

The agent ID alone is not enough. Each `query()` call starts a new session by default, and the transcript of a subagent (a separate agent instance spawned by the main agent) is accessible only when the same session is resumed. Mei must capture `session_id` from the first query's messages and hand it to the `resume` option. In Python, with `AGENTS` holding her agent definitions:

```python
options = ClaudeAgentOptions(
    allowed_tools=["Read", "Grep", "Glob", "Agent"],
    agents=AGENTS,
    resume=session_id,
)
```

In TypeScript the option is `resume: sessionId`. The prompt of the second query still includes the agent ID.